**Lab notebook: a board game rules assistant on the Claude API in Rust**

*Setup.* The assistant answers players' questions from a long rulebook. It uses `claude-opus-5-6` through the `anthropic` crate, the beta Rust SDK, whose interface can change in a minor release.

*Caching the rulebook.* The rulebook is the system prompt and is identical on every call, so it gets an explicit cache breakpoint. That means building a `TextBlockParam`, calling `cache_control` on it, and handing it to `system` as a one-element array.

```rust
use anthropic::types::messages::{
    CacheControl, MessageCreateParams, MessageParam, StopReason, TextBlockParam,
};

let system = TextBlockParam::new(rulebook).cache_control(CacheControl::ephemeral());
let params = MessageCreateParams::new(
    "claude-opus-5-6",
    [MessageParam::user("Can I trade on another player's turn?")],
    16000,
);
let message = client.messages().create(params.system([system])).await?;
println!("Cache read: {:?}", message.usage.cache_read_input_tokens);

match message.stop_reason {
    Some(StopReason::Refusal) => eprintln!("Refusal: {:?}", message.stop_details),
    Some(StopReason::MaxTokens) => eprintln!("Answer incomplete: raise max_tokens"),
    _ => println!("{}", message.text()),
}
```

*Measuring.* The figure to log on each call is `message.usage.cache_read_input_tokens`, the count of tokens served from the prompt cache.

*Alternative considered.* `params.cache_control(CacheControl::ephemeral())` is set on the request instead of on a block, and it caches up to the last cacheable block. The block-level form was kept here because the breakpoint was wanted exactly on the rulebook.

*Guarding the output.* A half-finished ruling would mislead players, so `stop_reason` is matched before the text is printed. `MaxTokens` means the reply was cut off and the limit should go up. `Refusal` means the model declined, and `stop_details` is logged in place of an answer.